**Two outcomes of lifting the budget**

What follows a raised or removed budget in Claude Managed Agents (beta) depends on what the budget was holding. With nothing still waiting (no run, no thread, no unread notice of a run's ending; a notice your interrupt holds is excluded), a session at `budget_reached` starts no work and emits another `session.status_idle`, this time lacking `budget_reached`. With dynamic workflow runs paused at the budget, the session returns to `running` unless a call is pending on your client. Every one of those runs, even one that had no working thread, emits `workflow_run.status_running`.